The `batches` property on `client.messages` is where the Anthropic TypeScript SDK (`@anthropic-ai/sdk`) keeps its support for batch processing on the Claude API. Two of its methods cover the round trip. Calling `create()` with a `requests` array submits a Message Batch, which is a set of Messages API requests sent together. Calling `results()` with the batch's ID reads the output, and it applies once the batch's `processing_status` is `'ended'`.

```typescript
const batch = await client.messages.batches.create({
  requests: [
    {
      custom_id: "my-first-request",
      params: {
        model: "claude-opus-5-6",
        max_tokens: 1024,
        messages: [{ role: "user", content: "Hello, world" }]
      }
    }
  ]
});
// After processing has ended:
const results = await client.messages.batches.results(batch.id);
```